**How to Check the Setup of a Zoom Contact Center Android Integration**

These steps follow the Contact Center Android preflight runbook in the Zoom plugin, part of Anthropic's knowledge-work-plugins repository. They cover what should be in place for the Contact Center UI to open.

**Step 1: Settle the target and mode.** Begin by confirming which channel you are targeting and which integration mode you are using on Android. The runbook notes that lifecycle rules differ between the Contact Center app path and the web embed path. If you are working with a mobile SDK, verify the native service lifecycle and the listener registration order as well.

**Step 2: Match the credential to the use case.** Chat, video and ZVA entry points need an `entryId`. Scheduled callback and campaign/tag use cases need an `apiKey`. Where in-client app behavior is needed, also verify the Zoom App credentials and the required scopes.

**Step 3: Compare your startup code with the expected sequence.** The runbook lays out four stages:

1. Initialize the SDK context early.
2. Get the channel service, and register listeners or delegates before taking any actions.
3. Authenticate or log in where that is required.
4. Start or fetch the channel UI, and handle engagement status transitions.

**Step 4: If the UI stays closed, revisit steps 2 and 3.** The runbook's fast decision tree, a short list that maps symptoms to likely causes, gives two explanations for a Contact Center UI that does not open. Either the `entryId` or `apiKey` is invalid, or the init/listener sequence is missing.